claude-tag-oncall is a plugin in Anthropic's claude-tag-plugins GitHub repository that provides oncall skills for Claude Tag, meaning @Claude in Slack. A team sets it up once. From then on, new incident channels start with that team's context, alert feeds are sorted into signal and noise, alerts and incidents are investigated and fixed where possible, customer problems that people report are run to closure, and the handoff between oncall rotations runs by itself.